`MemorySyncDeletions` is the Go name of the `EnvironmentWorker` deletion option for memory stores in self-hosted Claude Managed Agents sandboxes (beta). Python spells it `memory_sync_deletions` and TypeScript `memorySyncDeletions`. Go uses constants where the other two languages use strings:

| Python and TypeScript | Go |
| --- | --- |
| `"enabled"` | `environments.MemorySyncDeletionsEnabled` |
| `"log_only"` | `environments.MemorySyncDeletionsLogOnly` |
| `"disabled"` | `environments.MemorySyncDeletionsDisabled` |

Its scope is narrow. It determines whether a file that the agent deletes locally is deleted from the store too, and it has no effect on uploads or downloads.